# Worked example: tightening an unattended Claude Code setup

Mei maintains a script that calls `claude -p` and also operates her team's self-hosted runner. She updates both to Claude Code 2.1.359 (January 5, 2027) and works through three items.

**The local HTTP hook.** Her script uses an HTTP hook on localhost that skips the team's proxy. It had been discarding stderr, so she changes it to keep a copy:

```bash
claude -p "Summarize the open TODO comments" 2> claude-stderr.log
```

The release added a warning on stderr for when `claude -p` can't reach an HTTP hook on localhost that skips your proxy. With the redirect in place, that warning lands in `claude-stderr.log` whenever the hook is unreachable.

**The tool list.** A colleague typed the `disallowedTools` list, which names tools Claude may not use, with a Chinese keyboard layout, producing `Write，Edit`. Mei leaves it alone, because 2.1.359 added support for Chinese, Japanese and Arabic commas in these lists.

**The re-opened sessions.** Teammates sometimes re-open a session on the runner and have nothing to run yet. The runner was releasing those sessions at `--startup-timeout-min`, earlier than the team wanted, since Mei's `--release-idle-session-min` limit is the longer of the two. She adds `--ready-idle-counts-as-idle`, a self-hosted runner flag introduced in the same release. A session re-opened with nothing to run is now kept until `--release-idle-session-min` instead of being released at the startup timeout.